Getting one of Anthropic's Claude Agent SDK demos running locally takes three steps. First, copy the code and move into it:

```bash
git clone https://github.com/anthropics/claude-agent-sdk-demos.git
cd claude-agent-sdk-demos
```

Second, pick a demo and open its directory:

```bash
cd email-agent  # or excel-demo, or hello-world
```

Third, read the README inside that folder, because setup and usage details are specific to each demo in `anthropics/claude-agent-sdk-demos`. These applications are not meant for production deployment or use at scale.